Sending the assistant content back is how an application lets Claude carry on after a server-tool loop runs up against its iteration limit in the Messages API. To recognize the moment, inspect `stop_reason`, the response field that explains why generation stopped: it reads `"pause_turn"`. Requests made with Resumable Messages, which are in beta and allow one turn across several requests, are an exception and should be handled with the Resumable Messages steps.